**`/synthesize-research`**

`/synthesize-research` is the user research command in Anthropic's Product Management plugin. It takes interview notes, survey data, and support tickets and turns them into structured insights. In doing so it identifies themes, builds personas, and surfaces opportunity areas with supporting evidence. The example workflow in the plugin's README shows three ways to supply the research: pasting it, uploading files, or having it pulled from connected sources.